**How should I instruct the planning agent, especially when a worker fails?**

*I've got a planner and some search workers in Claude Managed Agents (beta). What should the planner do if a worker times out, and when is it allowed to answer?*

The orchestrator's system prompt in the Claude Cookbook orchestrator-pattern notebook covers both cases. It tells the orchestrator to break the question into focused sub-questions, delegate each through `create_agent`, and run several workers in parallel on independent sub-questions. When a report falls short, the orchestrator can send a follow-up with `send_to_agent`. If a worker returns an infrastructure error such as a rate limit or timeout, the same sub-question goes to a fresh worker. The orchestrator draws no conclusion until every worker has reported, then synthesizes one final answer.

The server supplies `create_agent` and `send_to_agent` automatically once the orchestrator has a `multiagent` block.